**Got an `apr_` ID for a Claude Tag domain entry. Can I fetch just that one in Python without paging through everything?**

Yes, use `retrieve`. The entry's `apr_` ID goes first as a positional argument, and the `capp_` ID of the Bundle that holds the entry goes in the `bundle_id` keyword:

```python
client = anthropic.Anthropic()

domain = client.beta.organization.claude_tag.bundles.domains.retrieve(
    "apr_01Tk7mWb4XcQ9dF2yLs8Vn3e",
    bundle_id="capp_011CZkZjLP1cWxj5EtMmdgbq",
)

print(domain.match.hosts)
```

The returned object exposes the entry's fields, and `domain.match.hosts` gives the hosts that it allows or blocks for Claude's network requests. Reading requires an Enterprise Admin API key with the `read:claude_tag` scope. The Claude Tag API is in beta, and only Claude Enterprise organizations have access.